**Inviting Claude to a channel outside the chosen list**

A Slack member who invites the app into another channel doesn't get around an admin's limit on Claude Tag. With **Respond in all channels** off and only chosen channels switched on, Claude says nothing in the newly joined channel. Typing `@Claude` there brings no answer to the request, only a notice saying Claude is disabled in that channel. Slack Connect channels, which are shared with another company, don't even get that: the mention produces neither a reply nor the notice.